**We just started stuffing whole contracts and data dumps into Claude prompts. At what size should I stop winging the layout, and what do I change?**

Treat roughly 20k tokens as the threshold: for large documents or data-rich inputs of 20k+ tokens, prompt structure deserves care. Three techniques apply to current Claude models (Claude 4.6 and later, plus Claude Haiku 4.5):

1. **Lead with the long material.** Documents go near the top, above your query, instructions and examples.
2. **Tag documents and metadata in XML.** With several files, each gets a `<document>` tag containing `<source>`, any other metadata subtags, and `<document_content>`.
3. **Request quotes first.** Have Claude pull out the relevant passages before it carries out the task, which helps it focus on what matters and ignore the rest.